# The sampling iteration as a unit of account

A request to the Claude Messages API can involve more than one round of sampling. Threshold compaction (beta header `compact-2026-01-12`, edit type `compact_20260112`) is one cause. When input tokens reach the configured trigger, the model first produces a summary of the conversation and then produces its reply. The summary is a sampling step of its own, so it is billed and it draws on rate limits.

The `usage.iterations` array makes these steps visible. A request that compacts reports a `compaction` iteration and, after it, the main `message` iteration:

```json
"iterations": [
  { "type": "compaction", "input_tokens": 180000, "output_tokens": 3500 },
  { "type": "message", "input_tokens": 23000, "output_tokens": 1000 }
]
```

The last entry describes the effective context size once compaction is done. Here the summarizing step read 180,000 input tokens, and the reply worked from 23,000.

The presence of the array proves nothing about compaction, because every response carries `usage.iterations` while the beta is enabled. What signals a fresh summary is an entry whose `type` is `compaction`, which appears only when the request itself triggered a new compaction. A later request that merely sends back an existing `compaction` block has no such entry, costs nothing extra for compaction, and has accurate top-level usage fields.

Iterations also determine when the trigger is tested in requests that use server tools, web search for example. The check happens at the start of each sampling iteration. One request might therefore cross the threshold and compact more than once. How often depends on the trigger value and on the volume of output the request generates.